To stop late tool answers from crashing a job-listing deduplicator, a developer added an empty `catch {}`, and now every kind of failure disappears without a trace. Only one failure should be skipped. In a Claude Managed Agents (beta) session with dynamic workflows, the server can refuse a `user.custom_tool_result` (your answer to a custom tool call) with a 400 once it has archived the calling thread. The TypeScript SDK raises that as `Anthropic.BadRequestError`.

```typescript
try {
  await client.beta.sessions.events.send(session.id, {
    events: [{
      type: "user.custom_tool_result",
      custom_tool_use_id: event.id,
      content: [{ type: "text", text: result }],
    }],
  });
} catch (error) {
  if (!(error instanceof Anthropic.BadRequestError)) throw error;
  console.log(`Answer to ${event.name} refused: ${error.message}`);
}
```

The first line of the `catch` rethrows anything else. The refusal alone is logged, and the loop continues reading events.